**Why is `ver` showing `1.0`? I expected v2.0 tokens for Claude API federation. The audience is an app registration my team already had.**

The reused registration explains it. Microsoft Entra ID picks the token version from a setting on the audience app registration, the one that represents the Claude API in your tenant. When `requestedAccessTokenVersion` is unset, Entra issues v1.0 tokens, and a decoded token shows `ver` as `1.0`. With `api.requestedAccessTokenVersion: 2` configured, it issues v2.0 tokens. You can federate v1.0 tokens with Anthropic, but four things differ: the issuer URL, the **Token issuer** choice in the Claude Console's Connect workload wizard, the `aud` value, and the claim carrying the caller's client ID (`appid` instead of `azp`).